**High-risk calls under `auto` in Claude Managed Agents**

A high-risk call is one that the server refuses when evaluating it under the Claude Managed Agents `auto` permission policy. The tool is not executed. In its place, the agent gets an error tool result with `is_error: true` and the text `Permission to use {tool_name} has been denied.` The session keeps running instead of pausing, and the client has no means of overriding the denial.